**Staggered starts in a Claude Code workflow fan-out**

Agents launched together by a workflow may share the same prompt-cache prefix. Rather than letting each one process that prefix uncached, Claude Code sends the first agent ahead and holds the rest until its first response begins, after which they can read the prefix from cache. The hold lasts at most five seconds (`5000` milliseconds) by default. Its upper bound comes from `CLAUDE_CODE_WORKFLOW_PREFIX_STAGGER_MS`, available since v2.1.229:

```bash
export CLAUDE_CODE_WORKFLOW_PREFIX_STAGGER_MS="10000"
```

There is no hold if that variable is `0` or if `DISABLE_PROMPT_CACHING` is set.